**Q: Suppose I misremember a deadline or a statute number while configuring ip-legal. Does it just write down whatever I say?**

It isn't supposed to. The cold-start-interview skill in Anthropic's claude-for-legal ip-legal plugin tells Claude to sanity-check legal facts you state before writing them into the configuration, provided they are things it can check. The list covers rule citations, statute numbers, case names, deadlines, thresholds, jurisdictions and registration numbers. If your answer conflicts with Claude's understanding or with something you pasted, it is to raise the conflict: "You said the threshold is X; my understanding is Y — can you confirm which goes in the profile?", followed by the tag `[premise flagged — verify]`. The skill's reason is that a wrong fact written into CLAUDE.md, the practice profile file, propagates into every future output.